Structured outputs, a Claude Platform feature that covers strict tool use and JSON outputs, aren't available for Claude Fable 5.2 or Claude Mythos 5.2 in an organization with customer-managed encryption keys (CMEK). Claude Fable 5.1 has the same limit. Requests in such an organization should drop `strict: true` and `output_config.format`, and the application's own code should validate what the model returns.